Getting a stalled `web_fetch` to run, after Claude called it together with one of your client tools, takes one more Claude API request. Answer each block whose type is `tool_use`, leave `tools` unchanged, and append the assistant response plus a user message made only of your results. The fetch happens on that request, and `web_fetch_tool_result` leads the returned content. In the Python SDK, the request is a second `client.messages.create` call; `output` stands for what your tool returned.

```python
tool_results = [
    {"type": "tool_result", "tool_use_id": block.id, "content": output}
    for block in response.content
    if block.type == "tool_use"
]

if response.stop_reason == "tool_use" and tool_results:
    continuation = client.messages.create(
        model="claude-opus-5-6",
        max_tokens=4096,
        tools=tools,
        messages=[
            *messages,
            {"role": "assistant", "content": response.content},
            {"role": "user", "content": tool_results},
        ],
    )
    print(continuation)
```